NetSuite is the ERP (enterprise resource planning) path for the top end in the inventory-planner skill of Anthropic's Small Business plugin. Its item records carry cost, preferred vendor, lead time and reorder points that someone has already set. The skill says to use those reorder points "as context, not as truth," because they are frequently years stale. It also considers it useful to point out where the computed number diverges from the stored one.